**Annotated listing: a Python request to Claude Opus 5.6, line by line**

This Python program sends a single Messages API request with an explicit effort level. Effort is the Claude Platform parameter that governs how many tokens Claude spends on a response.

```python
client = anthropic.Anthropic()

response = client.messages.create(
    model="claude-opus-5-6",
    max_tokens=4096,
    messages=[
        {"role": "user", "content": "Compare SQL and document databases for an inventory app"}
    ],
    output_config={"effort": "medium"},
)

for block in response.content:
    if block.type == "text":
        print(block.text)
```

**`output_config={"effort": "medium"}`.** In the Messages API, the level goes in `output_config.effort`. Managed Agents keeps it elsewhere, as `effort` on the agent's model object or in a session's model override. Either product applies a default when nothing is set, and for some models those two defaults are different.

**The value `"medium"`.** It is the second of five levels: `low`, `medium`, `high`, `xhigh`, `max`. Each step up buys capability with more tokens, and each step down gives some back for faster, cheaper responses. The top two levels are missing on some models. If a model's own recommended levels disagree with the general descriptions, follow the model's recommendations.

**`model="claude-opus-5-6"`.** Deleting the `output_config` line would change nothing here, because `medium` is already the Messages API default for Claude Opus 5.6, as it is for Claude Opus 5.5, Claude Sonnet 5.6 and Claude Haiku 5.5. The remaining effort-capable models default to `high`. Naming the default and omitting the parameter behave identically.

**The loop.** It walks `response.content` and prints only the blocks of type `"text"`. Effort reaches further than that printed text: it applies to tool calls and their function arguments, and to thinking whenever thinking is active. It works with thinking on or off, and lower levels produce fewer and terser tool calls.